**Q: We already run on Google Cloud. Do I have to use Anthropic's library to call Claude on Vertex AI, or are there other ways?**

Anthropic's library is one of three options. Your server can talk to Claude on Google Cloud's Vertex AI with Anthropic's SDKs, with Google's official Vertex SDKs, or with a plain HTTP request.

Whichever you choose, the request must include Google Cloud credentials, the model name, the list of messages, and a max tokens limit on how much the model can generate. The call also belongs on a server that you control, never in client-side code, because the request needs secret credentials that would be visible to anyone in a web or mobile client.